"Client tool" on the Claude API means any tool that the developer's code runs and that produces a `tool_use` block. Who designed the schema does not matter. A user-defined tool qualifies, and so does an Anthropic-schema tool such as the Bash tool. Server tools, which Anthropic runs and which appear as `server_tool_use` blocks, are the contrasting category.